Forms and notes account for seven tool names in one Claude connection for ministry data. Notes appear in `people_note_categories`, `people_notes` and `people_notes_create`. Forms appear in `people_form_fields`, `people_form_submissions`, `people_form_submissions_create` and `people_forms`. A reader looking for these identifiers will find them in the tool list of Planning Center, a listing in the Claude marketplace.